**Our JSON schema responses: portable from Claude Opus 5 to Claude Fable 5.2?**

*We have customer-managed encryption keys set up for the org, and every Claude Opus 5 request sets `output_config.format`. A teammate says only the model name needs changing. True?*

Your teammate is wrong for your organization. Under customer-managed encryption keys (CMEK), structured outputs are supported on Claude Opus 5 and unsupported on Claude Fable 5.2. Each Messages API request that you move to `claude-fable-5-2` needs two removals: `output_config.format`, and `strict: true` on any tool definitions. The checking then becomes your job, so validate Claude Fable 5.2's output in your own code before anything downstream uses it. This restriction is tied to CMEK organizations.